Distribution, permissions, freshness and observability are the concerns that Anthropic's data team addressed when it wrote up a year of experience running a data analytics agent in Slack. The team reduced that experience to its five most important learnings. Clement Peng and Lily Zhao wrote the piece, which Anthropic released on August 13, 2026 under the title "Self-service data analytics in Slack: how Anthropic deploys Claude Tag for ad-hoc questions."